To keep stored chats small, a help-desk developer named Aoife runs every long string through a clean-up step that trims whitespace and cuts off anything unreadable. One field in her history looks like gibberish, and she plans to shorten it too. That field must be left alone. In the beta Claude Messages API, an `advisor_tool_result` block (the result of the `advisor` server tool) can contain an `advisor_redacted_result`, and its `encrypted_content` string is an opaque blob produced by a prior response. It must be round-tripped verbatim, meaning that it goes into the later request exactly as it was received.

```json
{
  "type": "advisor_tool_result",
  "tool_use_id": "srvtoolu_abc123",
  "content": {
    "type": "advisor_redacted_result",
    "encrypted_content": "<the exact string from the earlier response>"
  }
}
```

Aoife should exempt `encrypted_content` from trimming, truncation and any other rewriting.